**Which Compliance API transcripts lack a default retention period?**

No default retention period is attached to transcripts that come from Claude Tag or from Cowork running in the cloud. Cowork can produce transcripts of two kinds, so the place where the session ran matters: the 6-year default belongs to sessions on a user's machine. The cloud Cowork and Claude Tag records form the category that Anthropic's Compliance API calls remote session transcripts.